**Worked example: three saves with the MagicSchool Connector**

Suppose a teacher is preparing a unit in Claude and the teacher's organization has enabled the MagicSchool Connector, listed on the Claude marketplace as MagicSchool AI. The teacher has unit planning notes, a lesson plan and an activity, and wants all three in the MagicSchool Resource Library, the destination for imported content. The example prompts on the connector's listing cover each case.

The planning notes go first. Importing planning materials is one of the listed uses, and its prompt reads: "Save these unit planning notes to MagicSchool so I can reuse them with my class."

Next is the lesson plan, which matches the prompt for saving teaching content: "Save this lesson plan to my MagicSchool Resource Library."

The activity is something the teacher expects to revise, so the prompt for creating reusable classroom resources applies: "Turn this activity into a MagicSchool resource I can edit and use later."

Two questions follow from these saves.

*Did MagicSchool generate any of the content through the connector?* No. The listing states that the connector does not use Raina, MagicSchool tools or MagicSchool AI providers to generate content.

*Which policies govern the three saved items?* MagicSchool's normal retention and privacy policies. Imported content is kept in the teacher's Resource Library on the same terms as content that the teacher saves manually in MagicSchool.